**How long will a non-interactive Claude Code run wait on background work, and can I change it?**

The default cap for `claude -p` is 10 minutes, counted from Claude's most recent turn. When it expires, Claude Code stops the background work and throws away whatever partial results that work had produced. Two situations let work run past the cap: a self-paced `/loop` wakeup is still pending, or a background command started by the main conversation is still running.

To pick a different cap, set the environment variable `CLAUDE_CODE_PRINT_BG_WAIT_CEILING_MS` to a value in milliseconds. A value of `0` removes the cap:

```bash
CLAUDE_CODE_PRINT_BG_WAIT_CEILING_MS=0 claude -p "<prompt>"
```